# Worked example: scripting a bucket migration for three EFS workspaces

Tomás maintains three workspaces on Enterprise Frontier Safeguards (EFS, in beta) that share one customer-owned Amazon S3 bucket, created with CloudFormation. All three send Sealed Safety Data there, and one also sends its Transcripts and Safety Cases. He wants to replace the bucket using the Admin API.

**Choosing the target.** He first considers Google Cloud Storage. That move would mean talking to his Anthropic account team, since Anthropic limits the number of buckets. He settles on a second S3 bucket.

**Creating it.** Tomás deploys a separate stack and leaves the existing one untouched. Had he updated the existing stack to point at the new bucket, Anthropic would have lost access to the old bucket while it still held his data. With Terraform, the equivalent would have been a separate folder.

**Registering and attaching.** He registers the new bucket through the Admin API and activates it. For each workspace he then sends the attach request with the new bucket's ID. For the workspace whose `transcripts_storage` names the old bucket, he sets that field to the new ID within the same request.

**Waiting.** Objects appear in the new bucket, and a colleague suggests deleting the old stack. Tomás declines. The move doesn't take effect right away, and new Sealed Safety Data can still be written to the old bucket for a while, even after the new one starts to fill. Removing the bucket or Anthropic's access early can lose new data. He keeps both until everything in the old bucket is past the retention period and the bucket is no longer listed under **Storage destinations**.